Marcus restarts his long-lived TypeScript agent every time someone edits a settings file or a project file. He also can't tell which instruction files the agent picked up when it behaves oddly.

The Claude Agent SDK has three hooks for file-related events. Hooks are callbacks that run your code when an agent event occurs:

- `ConfigChange` fires when a configuration file changes, for example to reload settings dynamically.
- `InstructionsLoaded` fires when a `CLAUDE.md` or rules file is loaded into context, for example to audit which instruction files load.
- `FileChanged` fires when a watched file is modified, created or deleted, for example to reload configuration when project files change.

Marcus reloads settings from `ConfigChange` and `FileChanged` callbacks and logs from an `InstructionsLoaded` callback, all registered in the `hooks` object of `options`. All three are TypeScript-only.